The GitHub proxy is a dedicated path for a Claude Tag channel session's GitHub API requests and git operations in an Anthropic-hosted environment. It keeps the GitHub credential outside the session sandbox and also applies push and GraphQL restrictions. The settings that govern other outbound traffic have no say over it: a credential's allowed websites, an allowed domain, and the environment's network access setting do not control this traffic.